The AWS Amplify YAML file for the Claude Customer Support Agent quickstart declares `version: 1` and defines two phases. The preBuild phase runs `npm ci --cache .npm --prefer-offline`. The build phase runs `npm run build`, the Next.js build, first, and afterwards appends four environment variables to `.env`.

```yaml
version: 1
frontend:
  phases:
    preBuild:
      commands:
        - npm ci --cache .npm --prefer-offline
    build:
      commands:
        - npm run build # Next.js build runs first
        - echo "ANTHROPIC_API_KEY=$ANTHROPIC_API_KEY" >> .env
        - echo "KNOWLEDGE_BASE_ID=$KNOWLEDGE_BASE_ID" >> .env
        - echo "BAWS_ACCESS_KEY_ID=$BAWS_ACCESS_KEY_ID" >> .env
        - echo "BAWS_SECRET_ACCESS_KEY=$BAWS_SECRET_ACCESS_KEY" >> .env
```